**A friend agreed to be my Linked billing test user. I told him it's pretend money until launch. Was I right?**

No, and he should hear the correction before he links. Testing a Linked billing app, a beta feature of the Claude API, uses real money. When your app bills a request to the organization that your friend linked, Anthropic charges that organization for it exactly as it would charge any customer. The **Testing** status restricts who can link, but it doesn't make requests free. What bounds his spending is the monthly spend cap that he has to set when he links: while the app isn't live, it must be $50 USD or less.